A wedding-planning app hands seating-chart jobs to an agent whose tools run on a server that is sometimes switched off. The developer was about to write a retry loop for jobs submitted during downtime.

Claude Managed Agents (beta) already holds such jobs. A self-hosted environment acts as a work queue, served by a worker process on your infrastructure. With the Python SDK on the Claude API, create a session on the environment and send it the task:

```python
client = anthropic.Anthropic()

session = client.beta.sessions.create(
    agent=agent_id,
    environment_id=environment_id,
)

client.beta.sessions.events.send(
    session.id,
    events=[
        {
            "type": "user.message",
            "content": [
                {"type": "text", "text": "Draft a seating chart for 12 tables."},
            ],
        },
    ],
)
```

Here `agent_id` and `environment_id` hold the IDs of your agent and your self-hosted environment. The session waits until a worker claims it. When no worker is connected, it remains queued and does not fail.